**What IAM policy gets the long-horizon coding agent demo past the access-denied problem with its `us.anthropic` Bedrock model?**

In `anthropics/riv2025-long-horizon-coding-agent-demo`, the default model `us.anthropic.claude-opus-4-6-v1` is a cross-region inference profile that the CDK-generated `anthropic.*` wildcard does not match. LEARNINGS.md fixes this with an inline policy that covers inference profiles:

```json
{
  "Version": "2012-10-17",
  "Statement": [{
    "Effect": "Allow",
    "Action": [
      "bedrock:InvokeModel",
      "bedrock:InvokeModelWithResponseStream"
    ],
    "Resource": [
      "arn:aws:bedrock:*::foundation-model/us.anthropic.*",
      "arn:aws:bedrock:*::foundation-model/anthropic.*",
      "arn:aws:bedrock:*:<ACCOUNT_ID>:inference-profile/*",
      "arn:aws:bedrock:*::foundation-model/*"
    ]
  }]
}
```

`<ACCOUNT_ID>` is your 12-digit AWS account number. The document also lists a root fix as still needed: update `infrastructure/lib/claude-code-stack.ts` so that the generated policy resource uses `us.anthropic.*`, or a wildcard that covers both prefixes.